Because NVIDIA OpenShell's installer both adds a system package and starts a service on the machine, Claude is told to get the user's permission before it installs anything during setup. Credentials are handled with similar care: neither a session token nor the environment key may ever be printed, and putting the key into the `.env` file is left to the user. Both instructions are ground rules of `openshell-sandbox`, the skill in anthropics/claude-quickstarts that walks through OpenShell as a self-hosted sandbox for Claude Managed Agents.